A garden-center chain is setting up two agents: one researches plant-disease outbreaks online, and the other only drafts shelf labels. The developer needs web access for the first and none for the second. In a YAML body for `ant beta:agents create`, the `ant` CLI command that creates a Claude Managed Agent (a beta resource), the built-in toolset is one entry under `tools:`:

```yaml
tools:
  - type: agent_toolset_20260401
    default_config: {permission_policy: {type: auto}}
    configs:
      - {name: web_fetch, enabled: true}
      - {name: web_search, enabled: true}
```

The entry has three parts: `type: agent_toolset_20260401`, a `default_config` with a `permission_policy` of type `auto`, and a `configs:` list that switches named tools on or off. `web_fetch` and `web_search` are enabled here because a research agent needs the web. The label-drafting agent does not, so its definition sets both to `enabled: false`.